**I don't work in fraud at all. Is the search code in that MongoDB + Claude Managed Agents example reusable, or is it tangled up in the demo agent?**

It's reusable. Each retrieval builder in the MongoDB Atlas cookbook is a Python function that returns a list of aggregation stages, so you can lift a single one into your own collection and your own agent's tools. The list goes straight to pymongo:

```python
hits = list(coll.aggregate(build_vector_pipeline(query_doc["embedding"], limit=3)))
```

Here `coll` is a pymongo collection and `query_doc` is a stored document whose embedding serves as the query vector. The cookbook's fraud-review agent calls these same functions through its custom tools. Index names and projected fields come from the cookbook's config module, so those need to match your collection.